**Q: I figured agents talking reliably to other agents would show up inside large companies first. Did BCG predict that?**

BCG predicted the reverse order. In Anthropic's 2026 State of AI Agents report, Boston Consulting Group said the first reliable agent-to-agent workflows will appear in consumer contexts before enterprise deployment. It also expected more agent-ready infrastructure to emerge, such as remote MCP (Model Context Protocol) servers, making broader ecosystems accessible to agents. According to BCG, this increased connectivity will place three demands on companies: they will need to streamline and integrate their data, design their own agent ecosystems, and implement change programs spanning people, technology and AI.